**Turning review criteria into field checks**

A security team wants to see plugins that declare something like an MCP server or CLI, plugins whose scan raised a concern or could not decide, and plugins whose scan ended in an error. With the Plugins API for Claude Enterprise, the first group has `reach` set to `remote`. The second has a `content_scan.assessment` of `warn`, `fail` or `unknown`, and the third has a `content_scan.status` of `errored`. One match is enough to flag. Excluding `warn` means accepting all failed scans that were allowed in claude.ai, since those can be reported as `warn`.